A language-tutoring chat has an agent that grades recorded pronunciation through a slow tool. The developer disabled the text box during grading and queued anything typed until the grade came back. Learners find the freeze annoying.

Claude Managed Agents can remove it, provided the session was created with `async_tools={"type": "enabled"}`; no later update turns the setting on. With async tools the agent can keep working and answer messages while calls run. Without them, it does nothing else until its tool calls have results.

The chat client needs two changes. It reads the learner's input outside the loop that reads the event stream, so neither task blocks the other. It also sends each message at once with `events.send` (`client.beta.sessions.events.send` in the Python SDK), even while the grading call is still open. The queue can go. Async tools can add runtime and token cost.